# Why Human-Agent Teams Need Deliberate Structure

A human-agent team is a group in which people and AI agents share the work. Claude Academy's course "Building Effective Human-Agent Teams" teaches four principles for keeping such a team healthy:

1. Clear roles
2. A written north star, which is the goal that the team works toward
3. Gradual release
4. The right information access

The strongest teams of this kind do not fall into good habits by accident. Their practices and norms are very intentional. What they have in common is that roles are clear, the north star is written, members can reach the right information, and trust exists on the team.

None of these qualities is new. A team made up entirely of people also benefits from knowing who does what, agreeing on a goal, having access to what it needs, and trusting its members. What changes when agents join is how much these qualities matter: each one becomes even more important.

The reason is pace. Human-agent teams tend to complete tasks at a higher rate, and so misalignment and error cost more. Consider a team preparing a product launch in which two members understand the goal differently. The faster tasks get finished, the more work has been built on that misunderstanding by the time someone notices it. For this reason the course treats setting the stage for success as critical.

**Check your understanding**

- Name the four principles of a healthy human-agent team.
- Explain why a higher rate of task completion raises the cost of a misunderstood goal.